Before placing a subscription purchase for a client, Nikhil, a developer at a Zoom partner, wants his portal to show what the order would change. Since the screen only displays information, he assumes a read permission will do.

The granular scopes reference in the Zoom plugin, from Anthropic's knowledge-work-plugins repository, says otherwise for Zoom Commerce orders. Previewing delta order metrics and subscriptions in an order is listed under the write-level OAuth scope, `zoom_commerce:write:order:admin`, the same permission used to create a subscription order for a Zoom partner. The read scope, `zoom_commerce:read:order:admin`, is listed for two other endpoints: getting order details by order reference ID and getting all orders for a Zoom partner. Nikhil's preview screen and submit button both rely on the write scope, while his order history page uses the read scope.